**I review container images before we run them. How is the MCP Inspector's Docker image hardened? Does it run as root?**

The Inspector doesn't run as root. In the MCP Inspector v2 Docker image it runs as the non-root `node` user, whose write access is limited to its home directory, and the installed package remains owned by `root`. The image is designed to be small and predictable in other ways as well. Its base is `node:22-slim`, pinned by digest. Dependency install scripts are never executed. PID 1 is `tini`, which reaps the processes that stdio servers leave behind. Network exposure is a separate matter that you control when publishing ports, so use `-p 127.0.0.1:6274:6274` to keep the Inspector reachable from your machine only.